Someone facing a real decision who wants it examined through ten different named problem-solving habits, and who wants the result boiled down to one call, is the person that the Genius Council plugin addresses. Lex from SigmaStudioz made it, and it appears among the plugins in the Claude marketplace on claude.com, where the listing has an "Add to Claude" button.